The head of engineering at a game studio finds that automated approvals have been switched on company-wide. Each of his administrators says they never opened that setting.

The Claude Compliance API activity feed (GET `/v1/compliance/activities`) can show how it happened. A `claude_code_approvals_org_settings_updated` activity records that Claude Approvals was set to on or off for the whole Claude organization, and the kind of `actor` tells the story. A person as actor set it in the organization's settings. A `system_actor` means a policy file in one of the organization's repositories turned it on. An `anthropic_actor` means Anthropic staff turned it off.

The `system_actor` and `anthropic_actor` cases happen only where the organization had no saved value. If his activity shows a `system_actor`, the administrators are right, and the cause is a policy file in one of the studio's repositories.